**The sample `checklist.md` for `pr-check`**

`checklist.md` is the file bundled with `pr-check`, an example pull request review skill in the skills reference of the claude-code-setup plugin (anthropics/claude-plugins-official). The skill reviews a PR against this project-specific list, and the sample version contains five items covering tests, leftover logging, error messages, API compatibility and database migrations:

```markdown
## PR Checklist

- [ ] Tests added for new functionality
- [ ] No console.log statements
- [ ] Error handling includes user-facing messages
- [ ] API changes are backwards compatible
- [ ] Database migrations are reversible
```